**An added host that lost `data/` and has no backup**

An added host of a Claude Enterprise MCP tunnel on Docker Compose normally gets its certificate by copying it from the first host during a rebuild without a backup. The exception is an install using your own server certificate, which is copied in on whichever host needs it. The first host has two further paths: your own certificate authority (CA) is copied in, and a CA that setup created calls for running setup with a new token. Together these choices make up the certificate step of the `data/` rebuild.